**Two handoffs from the saas-msa-review skill, compared**

The saas-msa-review skill, part of the commercial-legal plugin in Anthropic's claude-for-legal GitHub repository, guides Claude through reviews of SaaS subscription agreements. It passes work to two sibling skills, and the two handoffs differ in trigger and in purpose.

| | renewal-tracker | escalation-flagger |
|---|---|---|
| Trigger | Claude finds the renewal date and notice window | A SaaS-specific check hits the team's "never accept" or escalation-trigger list |
| Reference file | `skills/renewal-tracker/references/renewal-register.yaml` (full schema) | `~/.claude/plugins/config/claude-for-legal/commercial-legal/CLAUDE.md` (the lists) |
| Result | A record for the renewal register | The finding is routed by escalation-flagger |

The renewal handoff carries structured data. The register, which is renewal-tracker's list of agreements and their renewal terms, expects these fields:

```yaml
counterparty:         [name]
agreement:            [title]
signed_date:          [ISO date]
initial_term_end:     [ISO date]
renewal_mechanism:    [e.g., "auto-renew annual"]
notice_period_days:   [integer]
cancel_by_effective:            [ISO date — initial_term_end minus notice_period_days]
price_on_renewal:     [mechanism as written]
annual_value:         [integer, if stated]
business_owner:       [email, if known]
clm_id:               [id if available]
status:               active
```

Two of these fields have rules worth noting. `cancel_by_effective` is derived: it is the ISO date reached by subtracting `notice_period_days` from `initial_term_end`. `price_on_renewal`, by contrast, is taken from the contract and records the price mechanism as written.

The escalation handoff depends on the team's own playbook. What counts as "never accept" or as an escalation trigger is whatever the team recorded in the commercial-legal CLAUDE.md, and a SaaS-specific check that hits that list goes to escalation-flagger for routing.